# Glossary: Request-Shaping Terms in the Anthropic Go SDK

These entries cover the ways Go code controls the shape of a Claude API request body. Names such as `FooParams`, `Point` and `AnimalUnionParam` are illustrative.

**Explicit null.** A JSON `null` sent on purpose. A field of type `param.Opt[T]` (the type of most optional primitives) takes `param.Null[T]()`, as in `p.Name = param.Null[string]()`. A struct field takes `param.NullStruct[T]()`, as in `p.Point = param.NullStruct[Point]()`. In both cases `param.IsNull` then returns true for the field.

**Extra field.** A key added to the request body through the `.SetExtraFields(map[string]any)` method that request structs provide. It need not conform to the type that the API specifies, and it overwrites a struct field with the same key. For security reasons, pass only trusted data.

```go
p.SetExtraFields(map[string]any{"x": 0.01}) // "x" goes out as a float, not an int
```

**Override.** A custom value that stands in for a whole struct, made with the generic function `param.Override[T](any)`. It differs from an extra field in scope: an override swaps the entire value, while `SetExtraFields` changes or adds single keys.

```go
custom := param.Override[anthropic.FooParams](12) // a number where an object would be
```

**Request union.** A struct that represents a choice between variants, with one field per variant.

```go
type AnimalUnionParam struct {
	OfCat *Cat `json:",omitzero,inline"`
	OfDog *Dog `json:",omitzero,inline"`
}
```

**Variant field.** A union field whose name begins with `Of`. No more than one may be non-zero, and that one is what gets serialized. `param.IsOmitted()` tells whether a particular variant field is set.